BioKEA's biodiversity discovery stack, as the description of a Code with Claude session lists it, included four kinds of software: a sample-to-publication pipeline, analysis dashboards, citizen science games and internal tools. The description says a scientist-founder built the full stack and that Claude was the primary coding partner for the work.